**Share and Publish to org: two ways to distribute a Claude plugin internally**

**Share** and **Publish to org** are the two routes that a Claude Team or Enterprise plan offers for getting a plugin you created or uploaded to other people in your organization. **Share** hands the plugin directly to specific people whom you name. **Publish to org** places it in the organization's library, and from there an Owner decides who can find it and who can install it. Both routes are features of Team and Enterprise plans.